Before writing code that fetches the details of an organization's API key from Anthropic, check which credential the code will send, because this lookup requires an Admin API key. The operation is part of the Admin API and is meant for programmatic key management. In the curl call below, `$ANTHROPIC_API_KEY` must hold an Admin API key. The endpoint being called is Retrieve API Key, `GET /v1/organizations/api_keys/{api_key_id}`.

```bash
curl https://api.anthropic.com/v1/organizations/api_keys/$API_KEY_ID \
    -H 'anthropic-version: 2026-10-21' \
    -H "Authorization: Bearer $ANTHROPIC_API_KEY"
```